**Hand-maintained files versus automatic memories in Claude Code**

In Claude Code, `~/.claude/CLAUDE.md` (user level) and `./CLAUDE.md` (project level) are files you keep up yourself. What Claude Code saves automatically between sessions is stored apart from both. Each git repo root gets a directory of its own at `~/.claude/projects/<project>/memory/`, and the entries found there are written by auto-memory, the feature that records preferences, corrections and patterns.